On Monday morning, a data team at a grocery delivery service finds that Claude's setup in their Slack channel isn't what it was on Friday. A configuration job ran over the weekend. The developer starts digging through that job's logs to guess what it modified.

Claude Tag has a better record for this question. The Claude Tag Activity Feed events show which settings a change touched, so she can check them to learn what the weekend change affected.

This pairs with a second check in the Claude Tag API, which is in beta for Claude Enterprise organizations only and takes the header `anthropic-beta: experimental-claude-tag-2026-10-21`. Reading what applies in a channel shows every setting and where it comes from. The Activity Feed events answer "what changed", and the channel read answers "what applies". She uses the events to identify the touched settings, then reads the channel to inspect them.